**Prompt verdict timeout (ms)** accepts 1 to 10,000ms and defaults to 5,000ms in Inference hooks for Claude Enterprise. It measures the entire exchange with your AI security server, and a slower verdict counts as an unreachable server, so pick the lowest value that the server reliably meets. Look for it under **Check prompts and tool calls**, or under **Failure handling** if the page doesn't show that switch. It can be changed with the switch off, because **Test connection** and the circuit breaker's recovery checks use it as well.